After wiring Claude to the company's Atlassian tools, a developer at a robotics startup wants proof that colleagues use the integration. She searches the usage data for `mcp-atlassian`, the name she knows it by, and finds no match.

The connector usage endpoint of the Claude Enterprise Analytics API, part of the adoption data available on all Enterprise plans, normalizes connector names across sources. Different spellings of the same connector are reported under one name. `Atlassian MCP server`, `mcp-atlassian`, and `atlassian_MCP` all appear as `atlassian`.

Her search should match on `atlassian`. The usage shown under that name can include colleagues whose setup labeled the connector differently, so it is not limited to the spelling she started from. For other connectors, she can read the names that the endpoint returns and filter on those.